One question to a font-file quality tool can set off a dozen shell commands. The developer counts every network call toward the next "stay thorough" nudge, so nudges pile up in the middle of a single answer.

Anthropic's orchestration mode example for the Claude API, written in Python for `claude-opus-5-6`, measures the interval in user turns. The refresher is a one-line mid-conversation system message (supported models and platforms only), and its counter advances once per call to `ModeAgent.turn`, before the inner tool loop starts:

```python
self.messages.append({"role": "user", "content": user_input})
self.messages.extend(self._due_system_messages())
self._turns_since_reminder += 1

for _ in range(MAX_MAIN_TURNS):
    ...  # API requests and tool handling
```

However many requests that loop makes, the count moves by one. `_due_system_messages()` sets `_turns_since_reminder` back to 0 whenever it sends the full entry text `MODE_ENTER` or the refresher `MODE_REFRESH`, and the refresher becomes due at `TURNS_BETWEEN_REFRESHERS`.